While writing an on-call runbook for a job-board resume helper, an engineer wants to mark which failures a retry can't fix when a script links a Claude workspace to the company's Google Cloud Storage bucket.

Three values of `error.details.error_code` on an Admin API attach for Enterprise Frontier Safeguards (EFS, in beta) call for a change first:

- `baa_confirmation_required`: the organization has a Business Associate Agreement (BAA). Turn on EFS in the Claude Console and select the checkbox about protected health information.
- `workspace_policy_violation`: the organization's policy refuses the request, for example because it requires Anthropic Human Review. Change the policy first.
- `storage_profile_mismatch`: the bucket and the workspace must have the same user profile, or both have none. Do what the `message` says.

Unless the `message` lists saved changes, these failures change nothing.